**Q:** Reviewing a pull request for our terminal client, which runs on Claude Managed Agents. A contributor added Claude Code ASCII art to the help screen and restyled a few visual elements to match Claude Code, "as a tribute". I thought the branding rules only covered names. Merge?

**A:** Don't merge those parts, because the rules reach visuals too. For partners integrating the Claude Managed Agents beta, the disallowed list includes Claude Code-branded ASCII art and visual elements that mimic Claude Code, next to names such as "Claude Code" and "Claude Code Agent". Both changes in the pull request match that description. Ask the contributor for artwork and styling in your product's own brand. To credit Claude, use an allowed text form, such as "Claude Agent" or "{YourAgentName} Powered by Claude" if your agent already has a name.